### `budget_reached` doesn't always mean the money ran out

*I always took that stop reason to mean spend hit the cap, and that a higher cap fixes it. Is there any other cause?*

Yes, one. In Claude Managed Agents (beta), a budgeted session's usage can come to include a model with no public list price. The budget then can't measure the session's spend, and the session can pause with a `stop_reason` of `budget_reached`. Changing the budget is rejected in that state. Removing it resumes the session. In Python:

```python
unbudgeted_session = client.beta.sessions.update(session.id, budget=None)
```

Removal is one-way: a session whose budget has been removed cannot be given a new one, so it continues without a cap.